**How do I shut down a self-hosted Managed Agents worker in Python during a deploy so memory edits still get uploaded?**

Turn signals into cancellation yourself, because `EnvironmentWorker` installs no signal handlers. In Python, cancel the task that runs `run()` or `handle_item()`:

```python
task = asyncio.create_task(EnvironmentWorker(client, workdir="/workspace").handle_item())
loop = asyncio.get_running_loop()
for signum in (signal.SIGINT, signal.SIGTERM):
    loop.add_signal_handler(signum, task.cancel)
with contextlib.suppress(asyncio.CancelledError):
    await task
```

The TypeScript equivalent is aborting the `signal` passed to the worker, and in Go you cancel the context. Then have your deploy tooling send SIGTERM and wait at least 30 s before any hard kill. A cancelled worker still uploads changed memory files and removes the store directories, even in a container that is being stopped, whereas a killed worker does no teardown.